**Q:** What's with the `Reveal...` actions on Claude Platform on AWS? I'm reading through the `aws-external-anthropic` IAM actions and expected `Get` or `List`.

**A:** `Reveal` is the verb on the read routes for compliance review. The compliance routes map like this:

| Route | Action |
| --- | --- |
| `GET /v1/compliance/activities` | `ListComplianceActivities` |
| `GET /v1/compliance/review/cases` | `RevealAccountComplianceReviewCases` |
| `GET /v1/compliance/review/cases/{id}` | `RevealAccountComplianceReviewCases` |
| `POST /v1/compliance/review/cases/{id}/respond` | `RespondToAccountComplianceReviewCase` |
| `GET /v1/compliance/review/notices` | `RevealAccountComplianceReviewNotices` |
| `GET /v1/compliance/review/items/{id}` | `RevealAccountComplianceReviewItem` |

One action covers both the case list and a single case. `Get*` and `List*` wildcards don't match the `Reveal` names, although `List*` does match `ListComplianceActivities`. CloudTrail logs all of these as Management events, its control-plane type.